Two conditions must hold before a Claude for Government user can have Claude make a design or slide deck in the desktop app. The installed Claude Desktop has to be version 6.6395.0 or newer, and administrators must have enabled the capability, because it is off until they do. These requirements belong to Design and Slides, which are offered as beta features.